A product manager runs a launch channel that two divisions share, each from its own Slack workspace in the company's Enterprise Grid. Only her division's workspace has the Claude app. When she mentions @Claude, it replies: "This channel is shared with a workspace Claude hasn't been added to, so Claude can't check the channel for guests and can't respond here. A Slack org admin can add Claude to that workspace."

Claude Tag, which lets people work with Claude in Slack, checks a channel for guest accounts before it replies when the guest setting for that scope is **Restrict**. It can't run that membership check while one of the sharing workspaces lacks the app. She needs to ask a Slack org admin to add the Claude app to the other division's workspace. The check can run once every workspace sharing the channel has the app.